A CNC programmer leaves Fusion on its machining screen because that is where she expects toolpath work to happen. The next automated call crashes, and later calls seem to have lost track of which workspace is active.

According to the CAD adapter reference of the Claude for Manufacturing plugin, the Fusion connector's wrapper crashes when the active product is CAM. The reference says to make every call with the Design workspace active and to switch to Manufacture inside the script itself. After a crash, workspace sync is lost until a person clicks a workspace tab, so Claude is told to ask the user to do that. The programmer clicks a workspace tab to restore sync and keeps Design active when each call starts, letting the script make the move to Manufacture.